**`min_price_basis` and `limitations` in a commerce-agents merchant backend**

`min_price_basis`, a field of the pricing context in Anthropic's commerce-agents, says whether an item's price floor is its cost or a store rule. `limitations`, a list on the merchant context, records store-wide gaps such as a short order history, giving a source and one clause for each. The retail merchant example returns two: a 90-day order history and an email channel that reports no revenue. If the platform has no inventory-alert or order-issue object, the backend derives alerts and issues from stock and orders, returning only the kinds it can compute.